A tutoring app lets students upload photos of worksheets for Claude to review. The files are useless after a session, so the developer wrote a nightly job that lists everything and deletes old uploads. Another screen loads the whole list just to display a handful of known files.

The Files API on the Claude API, out of beta since August 19, 2026, addresses both workarounds in its current response format. Requests get that format when they are sent without the `files-api-2025-04-14` beta header.

File expiration replaces the cleanup job: set `expires_in_seconds` when uploading a file, and file objects report `expires_at`. When listing files, an `ids[]` filter narrows the result to particular files, and `page` and `next_page` handle pagination through long lists. If the app still sends the beta header to `/v1/files`, it receives the previous format, so dropping the header comes first.